**Before and after: rewriting an arithmetic demo for Claude Opus 5.6 (TypeScript SDK)**

A workshop demo shows Claude's reasoning next to its answer. It was written for an older Claude model, where extended thinking is enabled with a token budget of at least 1024 that stays under `max_tokens`.

```typescript
// Before: older model
const response = await client.messages.create({
  model: MODEL_ID,
  max_tokens: 16000,
  thinking: { type: "enabled", budget_tokens: 4000 },
  messages: [{ role: "user", content: "What is 27 * 453?" }],
});
```

Pointing this at Claude Opus 5.6 yields a 400, since `budget_tokens` is removed on Opus 4.7+. Models from Opus 4.6 and Sonnet 4.6 onward, along with Fable / Mythos 5/5.1/5.2, use adaptive thinking. The rewritten Claude API call is:

```typescript
// After: Claude Opus 5.6
const response = await client.messages.create({
  model: "claude-opus-5-6",
  max_tokens: 16000,
  thinking: { type: "adaptive", display: "summarized" },
  output_config: { effort: "high" },
  messages: [{ role: "user", content: "What is 27 * 453?" }],
});
```

Three things changed besides the model. The mode became `adaptive`. Depth moved from a token count to `output_config.effort`, set to `high` because Claude Opus 5.6 would otherwise run at `medium`. The `display: "summarized"` opt-in was added so that the audience has thinking text to read.

The output step walks the content blocks and branches on their type:

```typescript
for (const block of response.content) {
  if (block.type === "thinking") {
    console.log("Thinking:", block.thinking);
  } else if (block.type === "text") {
    console.log("Response:", block.text);
  }
}
```

Blocks of type `thinking` supply the reasoning, blocks of type `text` supply the answer, and the labels keep the two apart on screen.